Kofi's internal assistant has grown to dozens of functions, and most conversations touch only one or two. He would like rarely used ones, such as the yearly archive export, to stay out of the model's view until they are needed.

The Claude Messages API handles this with `defer_loading`, an optional boolean on a tool definition. When it is `true`, the tool is not included in the initial system prompt. It is loaded only when tool search returns it via a `tool_reference`.

```json
{
  "name": "export_archive",
  "description": "Export one year of records to a file.",
  "defer_loading": true,
  "input_schema": {
    "type": "object",
    "properties": { "year": { "type": "number" } },
    "required": ["year"]
  }
}
```

Kofi should note the dependency: a deferred tool reaches the model only through tool search, so the flag belongs on tools that he intends to have found that way.